**Claude never repeated the password in a reply. Why touch the thinking?**

*I searched every visible answer and it isn't there.*

Visible replies aren't the only place it can be. Each `thinking` or `redacted_thinking` block after the password appeared can repeat it, and the same holds for personal data or injected text. You can't read or edit what is inside those blocks, so you can neither rule one out nor patch it.

Setting `prefix_mismatch_behavior` to `"drop_block"` doesn't solve this. It keeps requests succeeding after an edit to the history, but the blocks remain in the history you store. Delete every such block after the first place the password appeared, or all of them if it was in `system` or `tools`.